**I'm an admin. If I put a `soft_deny` entry in managed settings, developers can't get around it, right?**

They can. Claude Code combines `autoMode` entries from every scope that the auto mode classifier reads. A developer can add personal entries to `environment`, `allow`, `soft_deny`, and `hard_deny`, though they can't remove anything that managed settings provide.

The catch is how the lists interact. Inside the classifier, allow rules act as exceptions to soft block rules. So a developer's own `allow` entry can override your organization's `soft_deny` entry even though your entry is still present. Treat the combination as additive, not as a hard policy boundary. To block matching calls before the classifier runs, use `permissions.deny` in managed settings.